Channel memory in Claude Tag (Claude working in a Slack workspace) holds the standing instructions people have given Claude for a channel, and those instructions apply to everyone's threads there. You can verify what was saved by asking Claude in that channel, "what do you remember about this channel?" This is a useful check right after telling Claude to remember something.